**Finding what each piece of a faster configuration contributes**

A faster Claude API configuration usually stacks several changes, such as prompt caching, another model and a different effort level. To learn what each piece adds, a measured latency search on an eval takes them out one at a time, alongside the chosen result in the same interleaved passes. Caching gets no exemption. For model, effort, thinking or fast mode, taking the change out means going back to whatever the current setup, called the baseline, uses. This stage is named "remove each kept change once."